**`mcp-publisher login dns azure-key-vault`**

This `mcp-publisher` CLI command authenticates to the official MCP Registry (in preview) through a DNS TXT record, using an ECDSA P-384 key stored in Azure Key Vault. It takes the domain, the vault name and the key name:

```bash
mcp-publisher login dns azure-key-vault --domain="${MY_DOMAIN}" --vault "${MY_KEY_VAULT}" --key "${MY_KEY_NAME}"
```

It is run twice. The first attempt displays the public key as an "Expected proof record" shaped like `${MY_DOMAIN}. IN TXT "v=MCPv1; k=ecdsap384; p=${PUBLIC_KEY}"`. Add that record at the apex of the domain, not under a selector, wait for it to propagate, and repeat the command to log in.